An IT help desk team had a multi-step agent job opening tickets when their database backup was taken. The job finished long ago. Now they are restoring that backup to self-hosted Claude Managed Agents and wonder whether the tickets could be opened twice.

They could. The job is a dynamic workflow run, and after a restore the server resumes every run that was open when the backup was taken. A resumed run can repeat its actions. This applies to backups taken on 0.20.0 or later; with a backup from an earlier release, the step can be skipped.

End any run that must not continue before starting the server, because the work restarts as soon as a server does. The tool is `cma-server sched`, which lists and ends runs while no server is running. The new release's archive includes instructions for using it.